**The Date Consistency Rule**

The Date Consistency Rule in the S&P Global plugin's `earnings-preview-single` skill (anthropics/financial-services) governs comparative stock returns: YTD, 1-year, 30-day and 90-day. All tickers must use exactly the same start and end dates. After the price data is written to `prices.csv`, Claude finds the first trading date present in every ticker's data and uses it as the common base date. If one ticker's history starts later than the others, the first overlapping date applies to all calculations. The appendix states the base date for every return calculation.